`ackReaction` is the setting in the Discord plugin's `access.json` that names the reaction the bot adds when it receives a message, serving as a "seen" acknowledgment. An example value is "👀". Setting it to an empty string disables the reaction. The plugin, which connects a Discord bot to Claude Code, is published in anthropics/claude-plugins-official.

```jsonc
// Reaction on receipt. Empty string disables.
"ackReaction": "👀"
```